Longer completion time is a possible side effect of packing many searches into one large batch of Claude requests. The reason is throttling, applied to each organization's web search requests so that shared capacity is protected. Price is unaffected, as a search run in a batch costs what it would in an ordinary Messages API request. Both points, equal pricing and per-organization throttling, describe the web search tool when it is used through the Message Batches API.